**Version 13.6.0 of the Anthropic C# SDK**

Version 13.6.0 of the Anthropic C# SDK came out on 2026-11-05 with three API additions. It added support for signing organization members out everywhere. It added an error code for ramp limit errors. It also added error codes for External Key validation failures, one day after 13.5.0 had introduced exception classes for API error codes.